**`read:compliance_org_data` versus `read:compliance_user_data` for groups**

`read:compliance_org_data` authorizes listing groups and retrieving one group in the Claude Compliance API, through List Compliance Groups (`GET /v1/compliance/groups`) and Get Compliance Group. It does not cover membership. List Compliance Group Members (`GET /v1/compliance/groups/{group_id}/members`) requires `read:compliance_user_data` instead. A Compliance Access Key meant to go from groups to the people inside them should therefore be created with both scopes.